`"is_error": true` marks the `tool_result` for a tool call that a Claude API application chose not to run. A skipped call still needs its result block, with a brief explanation as the content. A typical case is a batch of parallel tool calls executed sequentially, in which an earlier call fails and a later one is dropped:

```json
{
  "type": "tool_result",
  "tool_use_id": "toolu_02",
  "is_error": true,
  "content": "Not executed: the preceding write_file call failed."
}
```